**What Zoom scope do I ask for if my app needs to change phone number details on a sub account under Number Management?**

Among Zoom's classic OAuth scopes, that is `number_management_numbers:write:master`. An OAuth scope is a named permission that an app requests. The classic scopes reference in the Zoom plugin for Claude (`partner-built/zoom-plugin` in the anthropics/knowledge-work-plugins repository) describes this one as: Manage sub account's phone number detail in "Number Management". The reference names no associated APIs for this scope, unlike entries such as `phone:master` that come with a list of endpoints. A neighboring scope, `number_management_numbers:write:admin`, is described as managing phone number detail in "Number Management" with no mention of sub accounts.